**To upgrade an existing Claude prompt cache entry to an hour, I just resend the same prompt with the longer ttl while it's still warm, right?**

No, reading the entry doesn't extend it that way. On the Claude API, a request that reads an entry cached with a 5-minute TTL (time to live) restarts that entry's 5-minute lifetime. This holds even when the request now carries:

```json
"cache_control": {"type": "ephemeral", "ttl": "1h"}
```

So after that read, plan on five more minutes for the entry, not sixty. To see which duration a request actually wrote, look at `usage.cache_creation` in the response, which splits written tokens into `ephemeral_5m_input_tokens` and `ephemeral_1h_input_tokens`.